**Q: I came across something called Rillet in the Claude marketplace. What is it?**

Rillet is a plugin listed in the Claude marketplace at claude.com/marketplace/plugins/rillet. It connects Claude to your Rillet general ledger, and through that connection Claude can search, analyze and act on the data in your Rillet ERP (enterprise resource planning) system. The listing sums up its purpose in one line: "Search, analyze, and act on your Rillet ERP data". It is meant for people whose books are kept in Rillet, since the general ledger it connects to is Rillet's own. The marketplace page has an "Add to Claude" link for adding the plugin.